**Why members can still reach a restricted default model in Claude Code**

An admin may publish a model allowlist and find that members who pick Default still run the system's runtime default for their account, even though it is a model meant to be off limits. This can happen in Claude Code when `availableModels` is the only key set and matching is left at its default prefix mode. Two remedies exist. Adding `enforceAvailableModels` extends the allowlist to Default, and blocking the model itself also keeps it out.